**Q: Claude Code's fullscreen view isn't for me. How do I keep the conversation in my terminal's normal scrollback?**

Set `CLAUDE_CODE_DISABLE_ALTERNATE_SCREEN=1` in your environment before starting Claude Code. This variable arrived in version 2.1.132. It opts you out of the fullscreen alternate-screen renderer, and the conversation then stays in the terminal's native scrollback, where you scroll through it the way you would any other terminal output.

For a single run, you can set it on the command line:

```bash
CLAUDE_CODE_DISABLE_ALTERNATE_SCREEN=1 claude
```

You need 2.1.132 or later, since that is the release that introduced the option.